**My spawn hook says the Job was created, but no runner ever shows up. What am I missing?**

*I run on-demand self-hosted Claude Code runners as Kubernetes Jobs, behind the self-hosted Agent Proxy. `kubectl` reports success, and then nothing happens.*

A created Job doesn't prove that a pod is running. Kubernetes still shows the Job as created when its pod is refused, for example by the `restricted` Pod Security Standard enforced on the runners' namespace. Look for the refusal in that namespace's events:

```bash
kubectl -n claude-runners get events --field-selector reason=FailedCreate
```

If `restricted` is the cause, check that the runner's pod template has the non-root settings, such as `runAsNonRoot: true`, `allowPrivilegeEscalation: false`, and all capabilities dropped. Those settings belong in the template before you enforce the standard. The Agent Proxy is in public beta.